# First Page Versus Later Pages in the fsi-strip-profile Skill

Anthropic's anthropics/financial-services repository includes, in its investment-banking plugin, a skill named fsi-strip-profile that produces company profiles of one to four slides for pitch books. It prescribes the first page closely and leaves the pages after it free-form.

**Purpose.** The first page must pass what the skill calls a "30-second comprehension test" for a busy executive. Each later page elaborates on content that the first page introduced.

**Layout.** Page one has a fixed structure: a "Company Name (Ticker)" title at x=0.3, y=0.2 (9.4 inches wide, 0.35 tall) over four quadrants spanning y=0.6 to y=7.2, measured in inches. Those quadrants are to be equally sized and aligned. Later pages may use two columns split 40/60 or 50/50, a full-slide chart, or a sidebar.

**Styling.** The first-page rules name Arial as the font unless the user or brand guidelines specify another. Quadrant titles are in Title Case, so "Company Overview" is right and "COMPANY OVERVIEW" is wrong. Bullets open with a bolded key term, and the background is white, without boxes, fills or shading. For subsequent pages the instruction is shorter: keep typography and color scheme consistent.

**Order.** The first page's arrangement is set by its quadrants. For the rest, the skill suggests moving from Products/Market to Financial Analysis and then to Leadership.

**Charts.** Adding pages changes the chart requirement. A multi-slide profile needs 2-3 real PptxGenJS charts, never placeholder divs or static images. A profile that ends after one slide shows financials in a table to save space, and a chart appears only as the table's replacement.